**Q: It's only 25 tokens of status text. Surely the position in a cached Claude prompt can't matter much?**

Position decided the outcome in Anthropic's October 20, 2026 Messages API test on Claude Fable 5.1, Claude Opus 5.5, Claude Sonnet 5.5, and Claude Haiku 5.5 (a 101,000-token conversation, 5-minute cache, automatic caching, adaptive thinking, no tools). At the front or the end of the system prompt, 25 tokens meant nothing was read from the cache and all 101,000 tokens were written. As a mid-conversation system message, or at the end of the newest user turn, the request read everything and wrote only the new text. A system prompt edit can also return a 400 error on these four models when an earlier thinking block is sent back.